A clinic administrator at a law school is puzzled. Three summaries were drafted about the same housing case, one for the tenant, one for the professor and one for the judge, and they were handled differently for review. She wants to know where that difference comes from.

The `status` skill of the legal-clinic plugin, in Anthropic's claude-for-legal GitHub repository, routes each case status summary for supervision according to its audience. The audience is chosen when the command is run:

```
/legal-clinic:status client
/legal-clinic:status internal
/legal-clinic:status court
```

The routing follows the clinic's own config file at `~/.claude/plugins/config/claude-for-legal/legal-clinic/CLAUDE.md`, which holds the supervision style. To understand why a summary was flagged for review or left unflagged, she should look at two things: which audience it was written for, and what that file says.